Telemetry from tasks and Code sessions in a third-party (3P) deployment of Claude Desktop limits model responses, tool content and raw API bodies to 61,440 characters unless an administrator chooses another length. User prompts there are not subject to this limit. Any whole number between 256 and 15,000,000 is accepted as the new maximum. The managed-configuration key that holds it is `otlpAttrMaxChars` ("Telemetry attribute length limit"), available from version 2.31226.0.